After a manager lifts the spending cap on a stalled job, a publishing house's back-catalogue tool inserts a second row for the same batch of book blurbs. Its code adds a row each time it hears that work is under way.

The batch is a single dynamic workflow run in Claude Managed Agents (beta), started by the agent for work with many pieces. When the session reaches its budget, the spend cap set at session creation, the run pauses and `workflow_run.status_idle` reports it. Raising or removing the budget resumes the run, and every resume after a budget pause sends `workflow_run.status_running` again. One run can therefore emit that event several times.

The fix is to add rows on `workflow_run.created`, keyed by `workflow_run_id`, and let `workflow_run.status_running` merely update the existing row's state. When raising the cap, note that a budget's amount is in cents: `"500"` is $5.